**Q: At what point should I stop making direct Claude API calls for heavy reasoning work and do it some other way?**

Around 32,000 tokens of thinking. Responses take longer whenever Claude thinks, and a request that goes beyond roughly that much thinking can run into timeouts and connection limits. Batch processing is the recommended way to run such a request.

Treat the figure as approximate, and note that it refers to thinking tokens. It's unrelated to the 21,333 threshold at which the Python, TypeScript, Go, Ruby and Rust SDKs refuse a non-streaming `max_tokens` value. That one is a check in the SDK; the 32,000 guideline is about long requests surviving to the end.